Halfway through a long port, a contractor learns she must move the whole project to a different location on her machine. The chat session she was using will be gone, and she fears explaining everything again from scratch.

The run notes of Anthropic's Claude Code Migration Kit record exactly this event. During Run 2, the C → Rust port on 2026-06-11, the repository was relocated mid-run because of a workstation security policy on freshly built binaries. A brand-new session then resumed correctly at "Step 5, one failing test" from disk state alone.

The notes list this as a side receipt and treat it as proof of the kit's resume thesis, the idea that what is on disk is enough to pick the migration back up, under harsher conditions than had been planned.